**Q: Does Claude Desktop phone home with telemetry on Claude for Government? I ask because I see it contacting a few other hosts, and when we blocked them some icons disappeared.**

Those are two different things. In Claude for Government, Claude Desktop does not contact Anthropic-bound telemetry endpoints.

The app does reach a set of hosts classed as non-essential services, in addition to the Claude for Government service hostname it uses for configuration and model inference. Blocking the non-essential traffic doesn't stop the app from running, but it runs without icons, previews, and widgets. That matches the missing icons you noticed. If your users need those elements, allow the non-essential service hosts again.